Dmitri's company keeps its data in an in-house database, so he wrote his own class for saving agent transcripts. He now needs a test that shows it behaves as the Claude Agent SDK for TypeScript expects.

His class is a custom `SessionStore`, the adapter passed to `query()` as `options.sessionStore`. He validates it with the conformance harness from the SDK repository's examples, vendored (copied) into his project as `./conformance.ts`:

```typescript
import { describe, test } from 'vitest'
import { foldSessionSummary } from '@anthropic-ai/claude-agent-sdk'
import { runSessionStoreConformance } from './conformance.ts'

describe('MyStore', () => {
  runSessionStoreConformance(async () => new MyStore(/* fresh isolated state */), {
    test,
    foldSessionSummary,
  })
})
```

The first argument is a factory, and it must return a fresh, isolated store on every call, for example with a unique table name, key prefix or bucket prefix. `foldSessionSummary` is needed only if `MyStore` implements the optional `listSessionSummaries` method. The harness proves correctness, not resilience.